**Citations in Managed Agents**

*I assumed every Claude API feature carries over to Managed Agents, so I planned to switch on document citations there. Where's the setting?*

There isn't one, because that assumption doesn't hold for this feature: citations are not available in Managed Agents. The citations feature, which makes Claude return the exact passages from your documents that back each claim, is offered through the Messages API. To get cited responses, send the document in a Messages API request as a `document` content block with citations enabled. In the Python SDK, that means calling `client.messages.create` and including `"citations": {"enabled": True}` on the document block. All models support citations through the Messages API, so the limit concerns which API you call.